**Four checks before shipping a PHP client for Claude Managed Agents streaming**

Run through these questions against any PHP SDK code that reads a Managed Agents session's event stream through `$client->beta->sessions->events`, part of the SDK's beta namespace.

1. **Does `streamStream()` receive a streaming transporter?** The transporter is the HTTP client used for the request. Left on PHP's default buffered PSR-18 client, the call never returns, because the session stream is open-ended. Look for `new GuzzleHttp\Client(['stream' => true])` handed over as `requestOptions: ['transporter' => $streamingClient]`. Calls such as `events->send()` need no change and keep the default client.

2. **Is the stream open before the message is sent?** Events that occurred earlier than the opening are not delivered on the stream. The `streamStream()` line belongs above the line that sends `user.message`.

3. **Does the idle branch inspect the stop reason?** A `session.status_idle` event with the stop reason type `requires_action` says that the session is waiting for the client. Breaking there abandons the stream while the client still owes an answer.

4. **Is termination handled?** A `session.status_terminated` event ends the loop in every case, with no stop reason to examine.

Checks 3 and 4 together give the loop its two ways out:

```php
foreach ($stream as $event) {
    // ... handle the event ...
    if ($event->type === 'session.status_idle' && $event->stopReason->type !== 'requires_action') {
        break;
    }
    if ($event->type === 'session.status_terminated') {
        break;
    }
}
$stream->close();
```